After a weekend hackathon, Daniel has one vault left over from an agent prototype on the Claude API. He wants it gone, has only a terminal open, and would rather not set up a project for a single request.

One curl command to the beta Delete a Vault endpoint is enough. He puts the vault's ID (a string starting with `vlt_`) in `VAULT_ID` and his Anthropic API key in `ANTHROPIC_API_KEY`, then runs:

```bash
curl https://api.anthropic.com/v1/vaults/$VAULT_ID \
    -X DELETE \
    -H 'anthropic-version: 2026-10-21' \
    -H 'anthropic-beta: managed-agents-2026-04-01' \
    -H "Authorization: Bearer $ANTHROPIC_API_KEY"
```

The `-X DELETE` flag sets the HTTP method, the two `anthropic-` headers give the API version and the beta, and the key travels as a bearer token. On success Daniel gets status 200 and JSON whose `type` is `"vault_deleted"`.